An event planner has been told that Claude can build run-of-show documents using packaged task instructions, but he can't work out where to switch them on. These packages are called Skills, and enabling them on the web or in the Claude desktop app takes four steps:

1. Click your name in the lower left corner, then go to Settings > Capabilities.
2. Make sure Code execution and file creation is toggled on. Skills require it.
3. Open Customize > Skills from the left sidebar.
4. Click a skill to open it, then use the switch at the top of its page to turn it on or off.

If the planner's account is on a Team or Enterprise plan, the toggle in step 2 isn't shown, because an organization Owner controls it in Organization settings. In that case he skips to step 3.